Strict validation felt safe when a developer at an event-ticket resale site wrote it: any log entry with an unfamiliar label goes to a discard pile. The loader reads Anthropic's Compliance API Activity Feed, and the pile has begun filling with entries like this excerpt:

```json
{
  "type": "org_security_control_attestation_updated",
  "control": "directory_sync_enabled",
  "action": "attested",
  "status": "accepted_risk"
}
```

This is a Security posture activity. `control` names a recommended setting or practice, `action` says what happened to its attestation (a person's recorded statement about the control), and `status` is the attestation's value.

An Activity Feed handler should pass through any activity whose `type` it does not recognize. The rule covers field values too: if `control`, `action` or `status` holds a value the loader has never seen, the activity still goes through. Replace the discard branch with one that stores and forwards the activity.